**Q: Our recruiters live in Darwinbox. My guess is that the Claude integration can handle more than candidate lookup, like interviews and offers. Am I right?**

You are. The Claude marketplace listing for Darwinbox's MCP server says recruiters and HR teams can search candidates, move them through the pipeline, schedule interviews, submit feedback, trigger offers and run onboarding end to end. So the coverage extends from finding a candidate through to onboarding the person after an offer. Write actions in this flow go through review first: Claude displays the details and waits for confirmation before anything is filed in Darwinbox. Each recruiter works under their own Darwinbox role permissions and with the tools their organization has enabled for them.